**What `<frontend_aesthetics>` says about layout and variety**

Beyond fonts and colors, `<frontend_aesthetics>` (Anthropic's sample system prompt for frontend design with models such as Claude Opus 4.5 and Claude Opus 4.6) addresses structure and originality. Two entries in its avoid list cover them:

```text
- Predictable layouts and component patterns
- Cookie-cutter design that lacks context-specific character
```

The prompt then asks Claude to interpret the request creatively and to make unexpected choices that feel designed for the particular context. It also calls for variation, with Claude moving between light and dark themes, different fonts and different aesthetics.